Where to look for proof that two Messages API requests share a workspace depends on the platform. On Claude Models on Google Cloud (Anthropic managed), each request URL contains a workspace ID, and the two IDs should match. On the Claude API, the evidence is in the responses, in a header named `anthropic-workspace-id`. The check matters for cache diagnostics, the feature that explains prompt cache misses, because it compares requests only within the same organization and workspace.